**Q: Our backend exposes a REST-style MCP endpoint that expects a bearer token. How do I wire that into a Claude Code plugin?**

Use the HTTP server type, which connects to RESTful Model Context Protocol (MCP) servers with token authentication. The entry has `"type": "http"`, a `url` and `headers`, and the headers can carry the token along with custom values. This is the example from the mcp-integration skill in Anthropic's plugin-dev toolkit:

```json
{
  "api-service": {
    "type": "http",
    "url": "https://api.example.com/mcp",
    "headers": {
      "Authorization": "Bearer ${API_TOKEN}",
      "X-Custom-Header": "value"
    }
  }
}
```

Here `${API_TOKEN}` is filled in by environment variable substitution. The skill lists four use cases for HTTP: REST API-based MCP servers, token-based authentication, custom API backends and stateless interactions.